A team sets up Workload Identity Federation, or signs in with the `ant` CLI, and finds that its Claude API requests still go out on the previous key. Running `ant auth status` shows which credential the CLI is using. The Claude SDK and the CLI skip both newer methods whenever one environment variable remains set, and the fix is to unset it everywhere the code runs: `ANTHROPIC_API_KEY`.